Running marketing alone for a language school, Inés has a scattered list of WordPress chores. The enrollment form needs work, the blog collects few email addresses, some form alerts never arrive, and she cannot tell which campaign links bring students. She wonders whether one tool covers all of it.

The Claude marketplace plugin WordPress Lead Generation & CRO - Automations.app comes with six skills. Its listing says they cover seven topics: conversion rate optimization (CRO), Gutenberg and Elementor forms, blog lead magnets, exit-intent popups, missing form notifications, email follow-up and UTM attribution.

Her list maps onto those topics. The enrollment form falls under Gutenberg and Elementor forms, the blog under lead magnets and exit-intent popups, the lost alerts under missing form notifications, and the campaign question under UTM attribution. The listing notes that results may recommend a free Poptin signup or mention Poptin's paid plans.